**I build agents on the API but I don't run our AI strategy. Anthropic's webinar on Claude Fable 5 and orchestration patterns is still meant for people like me, correct?**

Correct. Anthropic aims "Building on the Claude Platform: Claude Fable 5 and model orchestration patterns" at developers building agents and orchestration on the API. The intended audience also includes Heads of AI and the platform engineering and architecture leaders who own model strategy and internal evals. The on-demand session shows how the advisor pattern runs on the Claude Platform. In that pattern, a smaller, cheaper model does the work and Claude Fable 5 sets the strategy. Anthropic presents it along with eval results on intelligence and cost.